A successful save of a scheduled deployment (an agent run at set times) on a self-hosted Claude Managed Agents server is no proof that its runs will start. When the deployment is created with a person's sign-in, its runs act as that person with the `user` role's default access. If they need a subagent, skill, or memory store that belongs to another person, the server still saves the deployment and then refuses each of its runs.